"Where are the graphs you showed me last week?" asks the editor of a sports-recap generator. Her colleague's results page had charts and prompt diffs, while hers has tables and links.

They ran different report builders from the `/claude-api hillclimb` workflow, which tunes a Claude app over repeated eval rounds. The colleague used the full viewer, `build-report.mjs`. It writes a self-contained `report.html` into the flow directory, `.claude/hillclimb/<flow>/`, holding an exec-summary table, trend charts, side-by-side transcript comparison and each round's diffs.

Her page came from the lite builder, `build-report-lite.mjs`, the fallback when the full viewer is not on disk. Its output is a summary table plus one row per eval case, showing the primary metric for each round and linking to each trace file, the saved conversation. To compare transcripts there, she opens the linked files.